**GetMemoryVersion (Claude Managed Agents)**

GetMemoryVersion fetches a single memory version from a memory store in Claude Managed Agents (beta). A memory version is an immutable snapshot, with a `memver_...` ID, of one mutation to a stored text document. The response carries the fields that ListMemoryVersions returns for that version and adds the full `content`.

```
GET /v1/memory_stores/{memory_store_id}/memory_versions/{version_id}
```